**My local MCP server uses the TypeScript SDK v2 over stdio. A quick `console.log` for debugging is harmless, right?**

No. In v2 of the MCP TypeScript SDK (`@modelcontextprotocol/server`), `serveStdio(createServer)` reads requests on stdin and writes responses on stdout, so stdout carries the protocol. Your own code must never write there, because a single `console.log` corrupts the JSON-RPC stream. Send logs to stderr with `console.error` instead. In the snippet below, `createServer` is your factory function, which builds an `McpServer`, registers its tools and returns it.

```typescript
import { serveStdio } from "@modelcontextprotocol/server/stdio";

serveStdio(createServer);
console.error("example-mcp-server running on stdio");
```